Mei, a data engineer, has been starting a tool server by hand before asking her Claude Code helper to run, then shutting it down afterward so it doesn't linger for the rest of the day. She would like the connection to come and go with the helper.

An inline entry in a subagent's `mcpServers` field behaves this way. Inline means the MCP server's definition is written inside the subagent's frontmatter. Claude Code connects such a server when the subagent starts, subject to the trust rule for the agent file's folder, and disconnects it when the last agent using it finishes. If two agents are using the server, it stays connected until both are done.

The other entry form, a plain string such as `- github`, works differently: it refers to a server already configured in the session and shares the parent session's connection.